After adding the company's documentation server to a centrally managed list, an administrator at a retailer hears that developers can't find it in their terminal sessions. The list is **Managed MCP servers**, on the **Connectors** page under **Organization settings > Desktop 3P** in the Enterprise Admin Console. Its servers are not added to Claude Code in the terminal, so the absence is normal. The entries still matter there: each entry's **Tool policy** applies to a plugin's MCP server that has the same name or URL. If a plugin supplies the documentation server under a matching name or URL, the administrator's policy governs its tools. For slow tools, the same page offers **MCP tool call timeout**, which sets Claude Code's default time limit for an MCP tool call.